The author of a command-line tool for syncing notes has a convenient idea: print a login link in the terminal, let the user open it on any phone or laptop, and have the tool sit waiting until someone approves with a Claude account.

That design conflicts with a warning for Sign in with Claude, which is in beta. When an app waits for the result of the sign-in, the sign-in has to be completed on the device running that app. If it can finish elsewhere, someone else can be signed in as the app's user.

The rule covers any app that waits this way, including desktop, mobile and CLI apps. For the notes tool, the author drops the open-it-anywhere link and designs the flow so that the sign-in completes on the same machine where the command was typed.